**Picking a Claude model for an issue-triage agent**

A developer building an agent to triage issues has to settle on a Claude model. The decision turns on how capable each candidate is, how fast it responds and how much it costs, with cost best compared per completed task and not per token. Anthropic covers this three-part evaluation across the Claude family in the guide called "Choosing the right model" (platform.claude.com/docs/en/about-claude/models/choosing-a-model).